Building an AI solution that draws on current information does not have to mean running one's own web search infrastructure. Anthropic's May 7, 2025 announcement offered developers another route: make requests to the Messages API with a search tool enabled, and Claude gains access to current data from the web. That tool is web search on the Anthropic API.